A signer reading a draft demand letter can tell the origin of every citation from a bracketed tag. `[user provided]` means it came from the intake or the seed doc used as a template, `[model knowledge — verify]` means it was recalled from training data, and `[web search — verify]` marks a web search result. A tool name, either `[Westlaw]`, `[CourtListener]`, `[Trellis]`, `[Descrybe]` or a specific MCP tool name, means a legal research connector retrieved it. This tagging scheme belongs to `/demand-draft` in the litigation-legal plugin of Anthropic's claude-for-legal repository.